An open-source maintainer, Jonas, remembers pulling a cloud session into his terminal with `claude --teleport`, being told it had succeeded, and finding the conversation blank. He took up the habit of scrolling back after each teleport to see whether the history had arrived.

What he saw matches how Claude Code could behave before v2.1.296. Those versions did not retry when reading a teleported session's history failed, and afterward they could open the session with an empty conversation while reporting success. From v2.1.296, when Claude Code finds the session but cannot read its history from Anthropic's servers, it doesn't open the session and prints:

```text
Failed to fetch session from Sessions API: Failed to fetch session logs
```

On seeing that, Jonas repeats the same teleport, and he reports the problem if the failure recurs.